An address that Claude composed on its own, with no earlier appearance elsewhere, will not be retrieved. Acceptable origins are user messages, client-side tool results, and earlier web search or web fetch results. A link from one of those origins is still refused if it seems to hold a password, API key or similar credential, except when the system prompt or a user message's text includes that credential. These limits are the exfiltration safeguards of the Claude Platform web fetch tool, and they reduce the risk without removing it.